A developer building a code-audit dashboard for a logistics firm faces a dilemma. She wants Claude Opus 4.8 to report every possible bug, yet the dashboard must show the worst ones first. A coverage-oriented prompt, one that favors complete reporting over filtering, can handle both needs:

```text
Your goal here is coverage: it is better to surface a finding that later gets filtered out than to silently drop a real bug. For each finding, include your confidence level and an estimated severity so a downstream filter can rank them.
```

The opening line tells the model which error is worse: a lost bug costs more than an extra report. The request for confidence and severity attaches two values to every finding, and her own ranking code can sort on them after the model has finished.